`option.WithJSONSet()` writes a value into the JSON body of a request made with the Anthropic Go SDK, at a location given as an sjson path. It covers fields that the typed params lack. In this call, `"some.json.path"` is the path and the map is the value placed there:

```go
client.Messages.New(
	context.TODO(),
	anthropic.MessageNewParams{
		MaxTokens: 1024,
		Messages: []anthropic.MessageParam{
			anthropic.NewUserMessage(anthropic.NewTextBlock("What is a quaternion?")),
		},
		Model: anthropic.ModelClaudeOpus5_6,
	},
	option.WithJSONSet("some.json.path", map[string]string{"my": "object"}),
)
```